# Troubleshooting: MCP Dynamic Client Registration Is Rejected Over Redirect URIs

**Applies to:** Model Context Protocol (MCP) clients that use Dynamic Client Registration, the mechanism for obtaining an OAuth client ID without user interaction. It is deprecated as of protocol version `2026-07-28` and remains for backwards compatibility.

**Symptom:** A desktop MCP client registers successfully with some authorization servers, but another one rejects its registration request. The client uses a redirect URI such as `http://localhost:3000/callback` and sends no `application_type`.

**Likely cause:** The rejecting server implements OpenID Connect (OIDC). An authorization server that supports both OIDC and Dynamic Client Registration may apply extra rules to redirect URIs depending on the `application_type` parameter, which OpenID Connect Dynamic Client Registration 1.0 defines. Under OIDC, a missing `application_type` is treated as `"web"`, and that default can conflict with native-style redirect URIs.

**Fix:**

1. Send the parameter. MCP clients MUST specify an appropriate `application_type` when they register dynamically. Including it is harmless elsewhere, since non-OIDC servers safely ignore it.
2. Retry if you wish. Following a rejection, a client MAY register again with an adjusted `application_type`, or with redirect URIs that meet the authorization server's requirements for the given application type.
3. Report the failure. Clients SHOULD give the user or developer a meaningful error when a registration request is rejected.

**Prevention:** Build the failure path in from the start. MCP clients MUST be ready for registration to fail because of redirect URI constraints when the authorization server implements OIDC.